**Which URL and credentials to use for Create External Key**

Create External Key registers a KMS key config for your organization. You can call it on three platforms, and the platform decides the base URL and the way you authenticate.

*If you use the Claude API directly*, POST to `https://api.anthropic.com/v1/organizations/external_keys` and send `Authorization: Bearer $ANTHROPIC_API_KEY`.

*If you use Claude Platform on AWS*, the host is not `api.anthropic.com`. POST to `https://aws-external-anthropic.$AWS_REGION.api.aws/v1/organizations/external_keys`. The request is signed with AWS SigV4 in place of a Bearer API key. In curl, that takes `--aws-sigv4 "aws:amz:$AWS_REGION:aws-external-anthropic"` and `--user "$AWS_ACCESS_KEY_ID:$AWS_SECRET_ACCESS_KEY"`, together with the header `x-amz-security-token: $AWS_SESSION_TOKEN`. The example call for this platform is also the only one of the three that adds an `anthropic-workspace-id` header.

*If you use Google Cloud (Anthropic managed)*, POST to `https://claude.googleapis.com/v1/projects/$ANTHROPIC_GOOGLE_CLOUD_PROJECT/locations/global/claudeOrganization/invoke/v1/organizations/external_keys`. The Authorization header still uses the Bearer scheme, but its value is a Google access token: `Authorization: Bearer $(gcloud auth application-default print-access-token)`.

Several things stay fixed across the three example calls. Each URL ends in `/v1/organizations/external_keys`. Each call sends `Content-Type: application/json` and `anthropic-version: 2026-10-21`. The JSON body is identical too: a `provider_config` object that identifies an AWS KMS key, and a `user_profile_id` that binds the key to a customer's user profile. One platform rule applies to the body's contents: on Claude Platform on AWS, alias ARNs in `kms_arn` are rejected, and your organization's own key must be a single-Region key.